IAM/SigV4 and an AWS-Console API key are the two credential types that a self-hosted Managed Agents worker can present on Claude Platform on AWS, where Anthropic operates the API behind AWS access control. SigV4 is AWS's request-signing scheme, and IAM is its access-control system. The worker setup also includes the managed policy `AnthropicSelfHostedEnvironmentAccess`. One credential is ruled out: environment keys generated in the Console don't work against the AWS endpoint, so a worker configured with one has to move to an AWS-based option.